**My understanding is that TinyFish's page reader handles one URL per request and can't cope with JavaScript-heavy sites. Correct?**

No, on both counts. The fetch tool in the TinyFish plugin for Claude reads a web page and extracts clean, token-efficient content, and its Claude marketplace listing says that this includes JavaScript-rendered pages. It is also not limited to a single address: with fetch, Claude can read, summarize, or scrape up to 10 URLs at once. Tasks that static fetching can't reach go to a different TinyFish tool, the web agent.